Every TRES Finance reconciliation query applies to one specific date, passed as `endDate`, so that date has to be fixed ahead of the first fetch. A date named by the user is taken as given. When none is mentioned, today becomes the default, and Claude tells the user about that assumption and invites a different date. The ISO form `YYYY-MM-DD` is used at each point. These pre-flight rules come from the `tres-recon-gaps` skill in the TRES Finance plugin for Claude Code.